# Decision guide: which filter to use when listing Managed Agents deployments

The Claude API's Managed Agents beta lists deployments at `GET /v1/deployments`. Every filter on this endpoint is an optional query parameter. Match the question you have to the parameter that answers it.

| You want | Use | Notes |
|---|---|---|
| The deployments of a single agent | `agent_id` | A string holding the agent's ID |
| Deployments created from some moment onward | `created_at[gte]` | Date-time, and the moment itself counts |
| Deployments created up to some moment | `created_at[lte]` | Date-time, and the moment itself counts |
| Only active deployments | `status=active` | Not usable with `include_archived` |
| Only paused deployments | `status=paused` | Not usable with `include_archived` |
| Active and paused together | No `status` | Omitting it returns both |
| Archived deployments as well | `include_archived=true` | Boolean, false by default |

**Do you need archived deployments?** Settle this first, because it rules out another option. Archived deployments stay out of the list unless `include_archived` is true, and that parameter cannot share a request with `status`. The `status` filter knows just two values, `active` and `paused`, so it offers no route to archived entries.

**Do you need a time window?** Supply the lower bound in `created_at[gte]` and the upper bound in `created_at[lte]`. Since both edges are inclusive, a deployment created at exactly `2026-03-15T10:00:00Z` matches a window that ends at that instant and also one that starts at it. Adjacent windows that share a boundary can therefore return the same deployment twice.

**Is the question about one agent?** Passing its ID, for example `agent_id=agent_011CZkYpogX7uDKUyvBTophP`, narrows the list on the server.